bind-historian-tags is a component of the Timebase Atlas plugin on the Claude marketplace. Its job, according to the listing, is to bind properties in Timebase Atlas, a knowledge graph for industrial data, to tags in Timebase Historian. The steps named include finding the tags, matching them to instances and properties, working out the binding paths for a whole series, and checking the property ranges and pins.